Before adapting a Zoom question router for his agency, a freelance developer wants the full list of places a question can be sent. In Anthropic's knowledge-work-plugins repository, the partner-built Zoom plugin answers this in its example TypeScript router for the `zoom-general` skill. A union type named `SkillId` lists 22 skills:

```ts
export type SkillId =
 | 'zoom-general'
 | 'zoom-rest-api'
 | 'zoom-mcp'
 | 'zoom-mcp/whiteboard'
 | 'zoom-webhooks'
 | 'zoom-websockets'
 | 'zoom-meeting-sdk'
 | 'zoom-meeting-sdk-web'
 | 'zoom-meeting-sdk-web-component-view'
 | 'zoom-video-sdk'
 | 'zoom-video-sdk-web'
 | 'zoom-apps-sdk'
 | 'zoom-rtms'
 | 'zoom-team-chat'
 | 'contact-center'
 | 'virtual-agent'
 | 'phone'
 | 'rivet-sdk'
 | 'probe-sdk'
 | 'zoom-ui-toolkit'
 | 'zoom-cobrowse-sdk'
 | 'zoom-oauth';
```

The router types both the primary skill and the chained supporting skills as `SkillId`, so every routing result uses these strings. He should copy the names exactly: five of them, `contact-center`, `virtual-agent`, `phone`, `rivet-sdk` and `probe-sdk`, have no `zoom-` prefix.